A developer at a telehealth startup wants to know whether a patient's laptop, camera and connection will work before the appointment begins, and she wonders if the Claude plugin her team installed has anything on the subject. It does. The partner-built Zoom plugin in Anthropic's knowledge-work-plugins GitHub repository contains a skill named probe-sdk, stored at `partner-built/zoom-plugin/skills/probe-sdk/SKILL.md`. The skill is background reference for the Zoom Probe SDK, and its subject is preflight diagnostics, meaning checks on user devices and networks that run before meeting or session workflows. The Zoom plugin as a whole helps with planning, building and debugging Zoom integrations, and probe-sdk is the part that fits her question, since she needs checks that happen ahead of the call.